**What `agent_with_overrides` can replace**

`agent_with_overrides` is the `type` value that lets a CreateSession request in the Claude Managed Agents beta swap agent settings for the new session alone. Five fields can be overridden: `model`, `system`, `tools`, `mcp_servers` and `skills`. The object also holds the agent's `id` and, optionally, a `version`. This form is the only place in a CreateSession body where those five fields belong; otherwise they are set on the agent itself.

```json
{
  "agent": {
    "type": "agent_with_overrides",
    "id": "agent_abc123",
    "skills": [{ "type": "anthropic", "skill_id": "xlsx" }]
  },
  "environment_id": "env_abc123"
}
```